**Q: Who does what inside a redesigned Claude project, and where do I give instructions?**

Redesigned Claude projects, launched in beta in Claude Code on September 17, 2026, have two roles: threads do the work, and a coordinator directs them. There are also two places to step in. The main project chat lets you monitor and guide overall progress, and opening an individual thread lets you examine and steer its details. Anthropic suggests briefing Claude in the project the way you would brief a chief of staff. Claude then routes the work, sending it either to new threads or to pre-existing ones.